The minimal eval recipe for Claude API preserved-thinking fixes applies when a fix affects model behavior and no eval exists. Preserved thinking, on models such as Claude Fable 5.1, invalidates reasoning after a history edit. The recipe has three parts. First comes a frozen set of 20-30 real captured conversations. Second is the cheapest per-conversation judgment for the workload: golden outputs to diff against, a short rubric, or an automated checker. Third is a runner that replays one configuration and reports pass rate beside break share, the share of conversations with a break.